**Repository settings that a self-hosted runner ignores**

A value in a repository's settings may have no effect on a Claude Code self-hosted runner, and the fix is to move it to user or managed settings. The number of repository settings disregarded this way grew in version 2.1.326, released November 16, 2026. The change applied to runners operating under `--trust-workspace false`.